**Coming from a chatbot platform that remembered each session for me. Where does the Claude API keep the conversation so far?**

In your application. The Claude API is stateless: a request knows nothing about the requests before it. To continue a chat, you hold the history yourself and send all of it in the `messages` array on every call, meaning each earlier `user` turn, each earlier `assistant` turn, and then the new question. The tenth request of a conversation therefore carries the nine previous exchanges along with the latest message. Whatever you leave out of `messages` is not part of the conversation that Claude sees on that call. There is one exception to resending the full history, which is when you use a message thread.